**Global Relay and the Claude Compliance API**

Global Relay uses Anthropic's Claude Compliance API to capture Claude Enterprise conversations, files, artifacts, and projects in a compliant archive. The archive supports eDiscovery, supervision, and retention requirements under regulations such as SEC Rule 17a-4 and FINRA rules. The Compliance API gives security and compliance platforms access to Claude data, and Global Relay is one of the providers with an integration and a setup guide for it.